**Q: First week with the Claude API here. Could someone show me a minimal Python example that makes Claude behave like a math tutor?**

Write the tutor's instructions as a plain string, called a system prompt, and hand it to `client.messages.create` through the `system` parameter:

```python
system_prompt = """
You are a patient math tutor.
Do not directly answer a student's questions.
Guide them to a solution step by step.
"""

client.messages.create(
    model=model,
    messages=messages,
    max_tokens=1000,
    system=system_prompt
)
```

The three lines each have a job. The first gives Claude a role, the second tells it not to hand over answers, and the third says what to do in their place. The example assumes that `client`, `model` and `messages` (the conversation so far) are already defined in your code.